Contact your Anthropic account team right away when you see that your bucket has stopped accepting writes in the Enterprise Frontier Safeguards beta. Retries of failed writes end after a limited time, and anything that never arrived is deleted. It isn't diverted to storage that Anthropic manages. Amazon S3 buckets and Google Cloud Storage buckets both work this way. The data at stake is the prompts, responses, and model reasoning encrypted in Anthropic's format, known as Sealed Safety Data.